Suppose one colleague administers the Claude Console organization while another manages the connector's listing on claude.ai. Neither can request the **Continue with Claude** review (a beta feature) with only one of those roles, because a single Claude account has to carry both. On the listing side, a Team or Enterprise organization should choose its Owner or Primary owner, since claude.ai Admins can't manage listings and custom roles may fail. On the Console side, the required role is Admin.